**Troubleshooting: workload identity federation setup in the Admin API (Python)**

Workload identity federation (WIF) ties an external issuer, such as GitHub Actions, to an Anthropic service account by way of a federation rule. These are the first things to check when setup or token exchange doesn't work.

**Service account or issuer creation is rejected.** Look at the credential. Calls like the following need an `org:admin` OAuth token (`ANTHROPIC_AUTH_TOKEN`), and API keys are refused:

```python
sa = client.beta.organization.service_accounts.create(name="inference-worker", organization_role="developer")
issuer = client.beta.organization.federation.issuers.create(
    name="github-actions",
    issuer_url="https://token.actions.githubusercontent.com",
    jwks={"type": "discovery"},
)
```

If both `ANTHROPIC_API_KEY` and `ANTHROPIC_AUTH_TOKEN` are set, the SDK picks the API key, so the OAuth token goes unused.

**The rule exists, but token exchange fails.** The exchange requires the service account to belong to the workspace named in the rule's `workspace_id`. Add it:

```python
client.beta.organization.service_accounts.workspaces.add(
    sa.id, workspace_id="wrkspc_...", workspace_role="workspace_developer"
)
```

This can't be the cause for a rule on the Default Workspace, since the service account is in that workspace from the start.

**A GitHub job doesn't match the rule.** Compare the rule with this pattern:

```python
match={"audience": "https://api.anthropic.com",
       "claims": {"repository_id": "<repo-id>", "repository_owner_id": "<owner-id>",
                  "ref": "refs/heads/main", "event_name": "push"}}
```

Confirm that the workflow asks for that same audience. If the rule relies on `subject_prefix`, switch it to `claims`: the subject (`sub`) that GitHub issues comes in more than one format.